Sofia, an infrastructure engineer, is told by the status check on her Terraform pull request that issues were found. She looks for comment bubbles on the diff, finds none, and starts rereading her own changes by hand to guess what was flagged.

The check comes from Code Review, Claude Code's reviewer for GitHub pull requests, and it has another way to point at specific code. A finding that has a line but wasn't posted as an inline comment shows up as an annotation on the lines concerned. To see these, she opens the **Files changed** tab on the pull request and looks for annotations there instead of comment threads.

This placement covers findings tied to a line. Findings can also surface in the severity table of the **Claude Code Review** check under the **Checks** tab, and in the **Conversation** tab.